# Case file: three review harnesses, three prompts for Claude Sonnet 5

A code-review harness is the pipeline around the model that produces review findings. Its shape determines what Claude Sonnet 5 should be told.

**Harness A has a finder followed by a deduplicator and a ranker.** When a separate stage verifies, deduplicates or ranks, the finding-stage prompt should state explicitly that the job at that stage is coverage and not filtering. The recommended text does this:

```text
Report every issue you find, including ones you are uncertain about or consider low-severity. Do not filter for importance or confidence at this stage - a separate verification step will do that. Your goal here is coverage: it is better to surface a finding that later gets filtered out than to silently drop a real bug. For each finding, include your confidence level and an estimated severity so a downstream filter can rank them.
```

**Harness B makes one call, and its owners want the full list.** The same prompt is usable here. It names a verification step, but an actual second step is not required. Harness B's owners should still know that moving confidence filtering out of the finding step often helps.

**Harness C makes one call, and its owners want Claude Sonnet 5 to filter for them.** Its current prompt says to flag "important" problems, which is a qualitative term. The fix is a concrete reporting threshold, such as: "report any bugs that could cause incorrect behavior, a test failure, or a misleading result; only omit nits like pure style or naming preferences."